Claude Security, Anthropic's codebase vulnerability scanner in beta on Enterprise plans, is charged at direct token cost only and carries no additional platform fee. Billed usage is broader than the scans themselves. It also includes the other work Claude Security does in a project: writing the threat model (the project's record used to decide what to flag and how to rate it), the project chat, and checking fixes.